`disableNonessentialServices` turns off non-essential services in Claude Desktop on third-party (3P). While it is `true`, a slide in a deck links to a video instead of playing it. The same thing happens when the organization is HIPAA-ready, which applies to organizations on the Enterprise Admin Console, and with Claude for Government, where videos are off by default.

```json
{
  "disableNonessentialServices": true
}
```